The IAM action `aws-external-anthropic:RotateWebhookSecret` authorizes exactly one route on Claude Platform on AWS, which controls API access through AWS IAM:

```text
POST /v1/webhooks/{id}/regenerate_signing_secret
```

This route regenerates the signing secret of a Claude Managed Agents webhook. None of the other webhook actions reaches it: a principal that holds `GetWebhook`, `ListWebhooks`, `CreateWebhook`, `UpdateWebhook` and `DeleteWebhook` together is still unable to make the call. In AWS CloudTrail, the request is recorded with the Management event type.